# Questions and Answers: What Get Session Tells You About a Managed Agents Session

**Which Claude API endpoint returns one session when I have its ID?**
Get Session does, at `GET /v1/sessions/{session_id}`. It is a beta endpoint for Managed Agents and retrieves a single session per call.

**Where in the response is the model ID?**
It is at `agent.model.id`. In the example response the model object looks like this:

```json
{"id": "claude-opus-5-5", "effort": {"type": "low"},
 "inference_geo": "inference_geo", "speed": "standard"}
```

Code that expects `agent.model` to be a string needs to read the `id` key instead.

**How are MCP servers shown?**
They appear in the `agent.mcp_servers` array. The example entry has the `name` `example-mcp`, a `type` of `url`, and a `url` of `https://example-server.modelcontextprotocol.io/sse`.

**Can I tell an Anthropic skill from a custom skill?**
Yes, the `type` field of each `agent.skills` entry distinguishes them. An Anthropic skill is written as `{"skill_id": "xlsx", "type": "anthropic", "version": "1"}`. A custom skill has `"type": "custom"` and an ID such as `skill_011CZkZFNu9hAbo3jZPRgTmx`. Both kinds carry the same three keys: `skill_id`, `type` and `version`.

**Where are evaluation results for the session?**
They are in the top-level `outcome_evaluations` array, not inside `agent`. Every entry has the type `outcome_evaluation` and an `outcome_id` beginning with `outc_`. In the example, the `description` is "Produce a 2-page summary as summary.md", the `result` is `"satisfied"`, and the `explanation` reads "All five sections present with inline citations." The entry also records `iteration` (0 in the example) and a `completed_at` timestamp.